**Where does the script run in programmatic tool calling, and what happens at the line that calls a tool?**

*Experienced backend dev; I want the execution sequence before I adopt this.*

Programmatic tool calling is the Claude API feature in which Claude composes several tool calls into one script. The script executes in the code execution container. At every tool invocation, the sequence is:

1. The container pauses.
2. The tool call executes.
3. The result is handed back to the running code.

The script then processes that result with normal control flow and carries on, pausing again at the next invocation. The result's destination is the code rather than Claude's context, and Claude receives just the final output of the script.